Audit logs on Claude Platform are deliberately left out of customer-managed encryption key (CMEK) coverage, along with the Activity Feed and telemetry network traffic such as OpenTelemetry. Anthropic's key encrypts all three. The reason is continuity: the customer can maintain compliance even if the customer's own key can't be used.